A plumber who runs a two-van business answers customer email from the cab between jobs. He would like help writing the replies, but they have to read as though he wrote them, since his name sits at the bottom.

Anthropic's Small Business plugin, published in the GitHub repository anthropics/knowledge-work-plugins, has a skill called inbox-manager. The skill includes a reply-drafting reference, `reference/reply_drafting.md`, that tells Claude how to draft email replies that go out under the business owner's name. It holds rules for every draft, patterns by email type, lines never to write, and instructions for handling the owner's edits.

In Claude Code, the plugin installs with two commands:

```bash
claude plugin marketplace add anthropics/knowledge-work-plugins
claude plugin install small-business@knowledge-work-plugins
```

In Cowork, it installs from claude.com/plugins. The plugin's README says nothing sends without the owner's say-so.